**Does Anthropic keep Microsoft 365 data that passes through the remote connector?**

*My colleague says the hosted Microsoft 365 connector for Claude Desktop copies our mailboxes onto Anthropic's servers. We run on third-party inference. Is that right?*

Not quite. The remote connector is a service in Anthropic's infrastructure: Claude Desktop calls it, and it calls Microsoft 365 in turn. Your data therefore does travel through Anthropic's systems, which are based in the United States, but Anthropic neither collects nor stores what transits that server. Keep a second path in mind too. Whatever Claude reads from mail or files joins the conversation, and the conversation is sent to your organization's inference provider. If Microsoft 365 traffic should stay between the device and Microsoft, use the local connector.